`getAllAccounts` and `getAccountDetails` are the GET operations in the Zoom Commerce API's Account Management tag, per the Commerce reference in the partner-built Zoom plugin (anthropics/knowledge-work-plugins).

```
GET /commerce/accounts
GET /commerce/accounts/{accountKey}
```

`getAllAccounts` returns the list of all accounts associated with a Zoom Partner/Sub-Reseller, by account type. `getAccountDetails` returns the account details for a Zoom Partner, Subreseller or End Customer.